Real connector tool names use opaque prefixes, so guessing a prefix is no way to learn whether a CRM, document store or email system is available. A missing tool may also simply be held back until `ToolSearch` loads it, in sessions where `ToolSearch` is offered. For those reasons Claude is told to check its tool list, then run `ToolSearch` by the name of any system not yet listed, and to count a system as connected if either check yields its tools. This test is set out in the prospect-intake skill of Anthropic's Claude for Financial Advisors plugin.